**Channel default model and threads already underway**

The channel default model in Claude Tag (Team and Enterprise plans) determines what new Slack threads start on, and it also reaches existing ones. A thread in progress moves to the new default at the next message that anyone posts in it. There is one exception: if someone in that thread has already had Claude switch models, the thread does not follow the channel default.